A developer's coding agent has a four-minute `run_tests` tool and a file lookup that returns in a moment. In the current design, everything stalls until the tests finish.

Async tools on the Claude Messages API fit this, and Anthropic's example Python loop shows how to treat the two kinds of call. When Claude calls `run_tests`, the loop starts the tests and answers right away with a running result:

```json
{
  "type": "tool_result",
  "tool_use_id": "toolu_01",
  "content": "Job 12 has started and is still running.",
  "status": "running"
}
```

When Claude calls the quick tool, the loop answers right away with a final result, even while the tests are running. A late result is a further `tool_result` for a call that was already answered as running. If one is ready when the loop answers calls, such as the finished test report, it goes in the same message as those answers.